# Code review: turning thinking off for a Go ticket classifier

A pull request moves a ticket classifier from Claude Opus 5 to Claude Opus 5.6. It uses the Anthropic Go SDK and keeps a line that disables thinking, Claude's internal reasoning step:

```go
params := anthropic.MessageNewParams{
    Model:     "claude-opus-5-6",
    MaxTokens: 16000,
    Thinking:  anthropic.ThinkingConfigParamUnion{OfDisabled: &anthropic.ThinkingConfigDisabledParam{}},
    Messages: []anthropic.MessageParam{
        anthropic.NewUserMessage(anthropic.NewTextBlock(ticket)),
    },
}
```

**Blocking: this request returns a 400.** The syntax is fine. A union with `OfDisabled` pointing at an empty `ThinkingConfigDisabledParam` is how Go code switches thinking off on a model that permits it. Claude Opus 5.6 does not permit it at any effort level, and neither do Claude Sonnet 5.6 or Claude Opus 5.5.

**Why it passed before.** Claude Opus 5 accepts `OfDisabled` as long as effort is `high` or lower, and `high` is that model's default. Even on Claude Opus 5, the same line fails with a 400 once effort is `xhigh` or `max`.

**Do not swap in a small budget.** Replacing the line with `ThinkingConfigParamOfEnabled` gets a 400 from Claude Opus 5.6 as well.

**Requested change.** Delete the `Thinking` line. To make Claude Opus 5.6 think less, lower `Effort`, the setting under `OutputConfig` that controls thinking depth. Pick the level knowing that the starting point has moved: Claude Opus 5.6, Claude Sonnet 5.6 and Claude Opus 5.5 default to `medium`, while Claude Opus 5 defaults to `high`.